**Why a new scheduled task in Claude may act without asking**

Someone used to Claude requesting approval before it changes a record in a connected tool, such as a ledger, should not assume the same will happen in work that runs on a schedule. That request depends on the user's permission setting, while a scheduled task carries an approval mode of its own. A new task might be configured to go ahead with no approval step, so the thing to do right after creating one is to open it and look at its approval mode.